Dmitri tagged a release of his Claude Code plugin by hand with `git tag secrets-vault--v2.1.0`, then noticed that `plugin.json` at that commit still carried the older number `2.0.0`. Another team's plugin depends on his with the range `~2.1.0`, and he worries their plugin will be disabled for a version mismatch.

It won't be. For a dependency resolved from git tags, Claude Code's constraint checks use the tag's version rather than the `version` in `plugin.json`, even when `plugin.json` at that commit lags behind. The tag says 2.1.0, which satisfies `~2.1.0`.

This rule covers tag-resolved dependencies. For `npm`, `archive`, and `command` sources, the version checked is the one in the dependency's `plugin.json`.

Release tags are still meant to match the manifest. Next time Dmitri can run `claude plugin tag --push`, which builds the tag name from the plugin's manifest.